The FHIR Developer agent skill, which gives Claude Code knowledge of the HL7 FHIR R4 healthcare data exchange standard, is installed with two commands run in Claude Code. The first adds the marketplace, and the second installs the plugin from it:

```
/plugin marketplace add anthropics/healthcare
/plugin install fhir-developer@healthcare
```

Run them in that order, with the marketplace command before the install command.